The `messages`-first ordering for Resumable Messages (beta) on Claude Models on Google Cloud (Google managed) covers every request body when prompt caching is in use. That includes the request that opens the turn as well as each one that resumes it. In all of them, `messages` precedes `resumption` and precedes any other top-level field that changes during the turn, such as `max_tokens` or `server_timeout_minutes` if the application varies them. There is one substitute: with the Python, Go, Java, or PHP SDK, keep `max_tokens` constant for the turn instead of ordering fields.